While debugging an infrastructure-monitoring agent, a developer sees that a shell command printed an API key into its output. The team is about to enable daily reviews of agent sessions on its self-hosted Claude Managed Agents server, and the developer asks where that output will travel.

With risk detection, session history goes to the organization's inference provider, the service through which the review calls to Claude are made. A check sends the content of each session that it reviews, and this includes any credential that appears in a tool result. The printed API key would be sent along if that session is reviewed.

The team should account for this before turning on risk detection for the monitoring agent. A related control, credential vaults, keeps credentials out of the agent's prompt and sandbox, and it can be used together with risk detection.